**Q: My Claude API agent adds a fresh status line to every request. Where should it go so prompt caching keeps working, and should I strip the stale ones out of history?**

Append it to the end of the newest user turn, after the last cache breakpoint (the marker for where the cached prefix ends). In that position the changing text sits behind everything cached.

Don't clean up the old ones. On each later request, resend every earlier turn exactly as you first sent it, outdated status line included. The Claude prompt cache matches the request prefix byte for byte, so removing or updating a line in an earlier turn is a change, and it invalidates everything after it.

For example, if turn 3 ended with "queue position: 7", it should still end that way when you send turn 4 with its own new status line.